**I'm new to Claude Managed Agents and a little nervous about a long session running up costs. Can I cap one at $25? I'd guess I just send `25` somewhere.**

You can, using the optional `budget` field when you create the session in the Managed Agents beta. It's a hard dollar cap on the session's list-priced spend. Sending 25 would be the wrong number, though: `amount` is in minor units, meaning cents, and it's an integer written as a string. For $25.00 send `"2500"`, and for $5 send `"500"`.

```json
{
  "agent": "agent_abc123",
  "environment_id": "env_abc123",
  "budget": {
    "type": "limit",
    "max_list_cost": { "amount": "2500", "currency": "USD" }
  }
}
```

`USD` is the only supported currency.